Comparing which plugins exist in each of a company's Claude organizations can be done with one key when those organizations share a parent. Every Plugins API `GET` request names its target in `organization_id`, and the target has to be a Claude Enterprise organization with access to the API. Only reading works this way, since write requests do not accept that parameter. The key must have been created for all linked organizations, with either the `read:org_audit` scope or the `read:compliance_org_data` scope.